**Tool-result clearing versus compaction: which fits**

Tool-result clearing removes old tool outputs from an agent's context on the Claude API, and compaction replaces older conversation with a summary. Clearing is the better choice when the bloat consists mostly of re-fetchable tool output. In that situation it costs less than compaction and is lossless, because the agent can simply call the tool again. Compaction is the right fit when the bloat is dialogue and reasoning, which cannot be fetched a second time.